**JSON output from a credential helper**

A credential helper for Claude Desktop on 3P (the executable that prints the inference token) can print a JSON object when it supplies request headers along with the token:

```json
{ "token": "...", "headers": { "X-Org-Route": "prod" } }
```

The app merges these headers over the ones configured in `inferenceCustomHeaders`. If both define the same header, the value printed by the helper is the one that applies.